# How Claude apps gateway protects the sign-in step

Claude apps gateway sits between developers' Claude Code CLIs and an organization's model upstreams, and it signs developers in through the organization's identity provider (IdP). The CLI signs in with the RFC 8628 device grant, in which the developer types a short `user_code` into the gateway's `/device` verification page.

A short code invites guessing, so its size and lifetime matter. Each `user_code` has 8 characters taken from an alphabet of 20. That gives 20⁸ possibilities, or about 2.56×10¹⁰, and a code stops working 10 minutes after it is issued.

Rate limiting is the second defense. The gateway limits requests per IP address on its device-grant endpoints, and the operator adjusts those limits with `rate_limits`. Their scope is narrow: they govern the sign-in flow and leave inference traffic alone.

Transport security is the operator's job, because the gateway accepts plain HTTP without refusing it. A production deployment serves `public_url` over HTTPS in one of two arrangements:

- The gateway's own listener handles TLS, configured through `listen.tls`.
- An ingress terminates TLS and forwards to replicas that speak plain HTTP.

Both arrangements need `listen.public_url` set. The IdP has to serve HTTPS in production as well, and the `Strict-Transport-Security` header is set at the ingress.